**Where does Claude Desktop on third-party (3P) look for its config on a Mac? Also, we push both a machine profile and a user profile. Can I split the keys between them?**

On macOS, Claude Desktop on 3P reads two managed (MDM) locations and one local location:

- Managed, machine: `/Library/Managed Preferences/com.anthropic.claudefordesktop.plist`
- Managed, user: `/Library/Managed Preferences/<user>/com.anthropic.claudefordesktop.plist`
- Local (user): `~/Library/Application Support/Claude-3p/configLibrary/`

As for splitting, don't. When a Mac has two managed profiles, put every key in the machine profile. Note that the local location is a directory, not a single file, and the app's in-app configuration window writes to it.